Claude Managed Agents (beta) lays out its workflow in five steps:

1. Create an agent, which defines the model, system prompt, tools, MCP servers and skills.
2. Create an environment, which sets where the agent runs: a cloud sandbox or a self-hosted sandbox.
3. Start a session that references the agent and the environment.
4. Send user messages as events and stream the responses.
5. Steer the agent with more user events while it runs, or interrupt it to change direction.